To pick the opening event for a scheduled run in Claude Managed Agents (beta), ask whether the job ends in a single deliverable. Conversational runs, and runs with nothing checkable at the end, begin with `user.message`. When the result is a dataset, a findings file or the weekly report, the rule already used for sessions applies: draft a rubric and start the deployment's `initial_events` with `user.define_outcome`.